**Code review: a CI step that calls ultrareview**

A pull request added this step to run ultrareview, Claude Code's research preview cloud review, on the team's own trusted checkout:

```bash
claude -p '/code-review ultra' > findings.txt
```

**Comment 1: wrong entry point.** Where ultrareview is available, `claude -p` launches the cloud review and exits without waiting, so the findings never reach `findings.txt`. When the review would bill usage credits, the `-p` run can even stop without launching. Use the `claude ultrareview` subcommand. It starts the same review as `/code-review ultra` with no interactive session, blocks until the remote review finishes, and prints findings to stdout. Progress messages go to stderr, which keeps the file parseable. It needs the same authentication and usage-credits configuration as the slash command.

**Comment 2: folder trust.** If the folder isn't trusted and the subcommand can't ask, as in CI, it exits with `Error: Workspace not trusted`. On Claude Code v2.1.309 or later, `--trust-workspace` trusts the current folder for that run only. Use it only for code we trust, because git and Claude Code can then run programs named in the folder's git configuration and project settings. The flag takes no value, so the base branch comes first.

```bash
claude ultrareview origin/main --trust-workspace > findings.txt
```

**Comment 3: exit codes.** Don't read 0 as "no bugs". It means the review completed, with or without findings. Code 1 covers a failed launch, a stopped review, a cloud session error, a timeout, or an untrusted folder, including answering `n`, pressing Enter, or pressing Ctrl-C at the trust question. Code 130 means Ctrl-C during launch, while waiting for findings, or while sending the `--post` comment.